**New here. A coworker sent me a plugin for Claude Desktop, and our company uses the 3P setup. Where do I put it, and what's actually inside one of these?**

Open the **Plugins** page. In Claude Desktop on third-party (3P), that is where users install or upload plugins, provided the administrator hasn't restricted it. A plugin is a bundle that can contain skills, hooks, slash commands, sub-agents and MCP (Model Context Protocol) servers. Since your coworker's plugin isn't one that your organization provided, Claude Desktop may ask whether to continue when you upload it, because such a plugin may run code on your device. The plugin you add is stored locally and applies only to that device.